**Memory growth in long Claude Agent SDK sessions**

Memory growth over long sessions is a known limitation to plan for when self-hosting the Claude Agent SDK. Each session runs in its own `claude` CLI subprocess, and memory usage rises with session length and tool activity. There are two recommended responses: put a cap on session length, or recycle the subprocesses periodically.